**Q: Our client has a few weak spots and some adjusted numbers. How does the cim-builder skill say to handle those in the CIM?**

The cim-builder skill in Anthropic's Investment Banking plugin describes the Confidential Information Memorandum (CIM) as a sales document, so it should lead with the company's strengths. It should not hide material issues, however, and the skill gives a practical reason: "buyers will find them in diligence". On the adjusted numbers, the skill says that financial normalization and pro forma adjustments, meaning changes made to the reported figures, should be clearly labeled and explained.